After an agent run ends somewhere unexpected, a QA tester working with the computer-use-best-practices project in Anthropic's claude-quickstarts repository wants two things. He wants to know what gets saved for later review, and he wants to adjust what scrolls past in his terminal during a run.

The project splits these jobs across two files. `computer_use/trajectory.py` handles the saved record, called a trajectory: the on-disk transcript, its images and a scratch directory created per run. Trajectories are recorded under `runs/…`.

The live display belongs to `computer_use/render.py`, which handles terminal output: turn headers, deltas, usage and banners. To change what is written to disk, the tester edits `trajectory.py`; to change how a turn looks on screen, he edits `render.py`.